The Parameters tab of the Claude app in OneLogin is where SAML attribute mapping for single sign-on is configured. Add a field with the Field name `email` and the Value `Email`, which is OneLogin's Email field for the person. Team plans, Enterprise plans, and Console organizations with a parent organization all add this mapping. Where SCIM provisioning is enabled (Enterprise plans and eligible Console organizations only), it must use this same Email field.